**Claude Code artifacts unavailable behind a proxy, VPN, or web filter**

On a filtered network, Claude Code may explain that it can't publish an artifact (an interactive page on claude.ai) because your organization's policy didn't load. Without that policy the feature stays unavailable. Claude Code continues trying in the background, so artifacts come back after the policy arrives, as long as it permits them. The fix is to have the person who operates the VPN, proxy, or web filter allow the host that serves the policy, `api.anthropic.com`.